Six triggers are available to anyone automating mail in Anthropic's Email Agent Demo. Five respond to something happening to a message: it arrives (`email_received`, the most common choice), is sent (`email_sent`), is starred (`email_starred`), is archived (`email_archived`) or gets a label (`email_labeled`). For actions driven by the clock there is `scheduled_time`, a cron-based trigger that needs a scheduler to be set up. The listener-creator skill lists these as the event types a listener can use.